`/supervisor-review-queue` is the command in Anthropic's legal-clinic plugin that becomes active when a clinic's supervision style moves from informal to a formal review queue. The plugin's customize skill, which makes that edit to the clinic profile, gives Claude this explanation for the user: "`/supervisor-review-queue` becomes active — student output will land there for supervisor sign-off before it goes to the client."